A developer at a logistics firm is turning one value into another in Rust code that calls the Claude API. He wants to tell at a glance which conversions validate their input, which skip validation, and which might lose data.

The conversion rules in the CLAUDE.md of anthropics/anthropic-sdk-rust, the Anthropic Rust SDK, assign a meaning to each name:

- `TryFrom` checks.
- `from_raw` is the visible way not to check, so a skipped check shows in the code.
- `From` cannot fail and loses nothing, unless its docs list what it drops.

For a `From` conversion, he reads the docs to see whether anything is listed as dropped. One conversion he will not find: a stable request type and its beta copy have no public conversion between them.